Some mornings the roster file at an ad-tech firm is shorter than the day before, and the Go job that writes it never logs a complaint. The job loops over the members of the firm's Anthropic organization and saves whatever it collected once the loop stops.

The missing step is the error check. The job uses Claude Platform's Admin API, which manages members, workspaces and keys. In the Go SDK (releases from August 26, 2026 on), auto-paging has three parts: `ListAutoPaging` starts it, `Next()` and `Current()` step through members across pages, and `Err()` is checked after the loop.

```go
users := client.Beta.Organization.Users.ListAutoPaging(ctx, anthropic.BetaOrganizationUserListParams{Limit: anthropic.Int(10)})
for users.Next() {
	user := users.Current() // ...
}
if err := users.Err(); err != nil { /* handle */ }
```

With that last line in place, the job can keep yesterday's file and raise an alert whenever `err` is not nil.